# Four Handlers Compared: The Zoom Plugin's Breakout Room Workflow for Windows

The Zoom plugin's C++ workflow for breakout rooms in the Zoom Windows Meeting SDK is split across four handler functions. They differ in which role interfaces they receive. A role interface is an object the SDK delivers through a callback when the user gains a breakout room role: `IBOCreator` for Creator, `IBOData` for Data, `IBOAdmin` for Admin and `IBOAttendee` for Attendee.

| Handler | Parameters | Calls, in order |
|---|---|---|
| `OnInMeeting` | none | `SetupBreakoutRoomListener()` |
| `OnCreatorRoleReceived` | `IBOCreator* creator, IBOData* data` | `ConfigureBreakoutRooms(creator)`, then `creator->CreateBO()` |
| `OnRoomsCreated` | `IBOCreator* creator, IBOData* data, IBOAdmin* admin` | `PreassignUser(creator, data, userName, roomName)`, then `StartBreakoutRooms(admin)` |
| `OnAttendeeRoleReceived` | `IBOAttendee* attendee` | `JoinMyBreakoutRoom(attendee)` |

`OnInMeeting()` is the only handler that takes no role interface. Its job is to install the listener first and then wait for the role callbacks that supply those interfaces.

`OnCreatorRoleReceived` accepts two interfaces, but both of its actions go through the Creator object. Options are configured before any room exists, and each room is then made with a wide-string name, as in `creator->CreateBO(L"Team Alpha")`.

`OnRoomsCreated` uses the most interfaces, three in all. Preassignment takes Creator and Data together, as in `PreassignUser(creator, data, L"John", L"Team Alpha")`, while starting the rooms takes Admin alone.

`OnAttendeeRoleReceived` belongs to the participant rather than the host. It needs only the Attendee interface, and its one call joins the participant to their assigned breakout room once that role has been received.